A developer building a language-tutoring app wants to try several Claude models on the same practice dialogues. She has started writing a lookup table that records which models accept a plain chat request and which would need some other entry point.

That table is unnecessary. The Messages API, Anthropic's interface for prompting Claude directly, has the status "Available" for all Claude models on each platform that supports it, and no model is left out. Her comparison script in the Python SDK can call the same method and loop over model names:

```python
import anthropic

client = anthropic.Anthropic()
for model in ["claude-opus-5-6", "claude-sonnet-5-6", "claude-haiku-5-5"]:
    message = client.messages.create(
        model=model,
        max_tokens=1024,
        messages=[{"role": "user", "content": "Greet me in simple Spanish."}],
    )
    print(message)
```

Each response carries a `model` field, so she can label every reply with the model that wrote it.